An `ant apply`-managed agent in Claude Managed Agents (beta) is one whose definition lives in a version-controlled file that the `ant` CLI syncs. Such an agent is changed by editing the file and running the command again:

```bash
# after editing the agent's file
ant apply
```

A direct update call such as `POST /v1/agents/{id}` should not be used on it. Any update made outside the files makes the next `ant apply` refuse to run.